**I imported my export file and my projects are listed, so I assume they're ready to go. Right?**

Not quite. A Claude Desktop on third-party (3P) export moves projects, but each one needs action from you on the new device. Open the project's page and accept the project's instructions, and do this for every project. Then, if you want to use a project's files in Chat, add the project's folder again. The folder step is needed even when the project's files came across in the export, so seeing the project in your list doesn't mean Chat can use its files yet.